**What's the actual difference between client-side and server-side compaction, and which one does the tool runner use?**

Compaction summarizes a conversation, and the two kinds differ in where the work happens. Client-side compaction produced the summary through an extra request sent by the client. Server-side compaction does the summarizing inside the Claude API.

In the TypeScript and Ruby SDK versions for API version `2026-10-21`, the tool runner (`client.beta.messages.toolRunner` in TypeScript, `client.beta.messages.tool_runner` in Ruby) no longer has client-side compaction. It was removed in favor of the server-side kind, and the `compactionControl` and `compaction_control:` options went with it. For automatic compaction, send the `compact-2026-01-12` beta with a `compact_20260112` edit in `context_management`.